Faster similarity scoring is available without changing any results when the vectors come from Voyage AI. The reason is their unit length: every embedding is normalized to 1. Under that condition Euclidean distance orders results exactly as cosine similarity does, and cosine similarity is in turn equivalent to a function that is quicker to compute. That function is dot-product similarity, which a search over Voyage AI embeddings can use in place of cosine.